Viktor maintains deployment scripts for a chain of veterinary clinics. A setup job ran twice, and the second run failed while adding a stored login through the Claude API. He suspects a duplicate and wants to find the entry it collided with.

The response is HTTP 409 with the error code `credential_already_exists`. In the Claude API beta reference, this means another credential of the Bundle, the object that holds credentials, has the same `allowed_hosts` and `path_prefixes`. The match involves both fields.

The error identifies the other credential. Its `details` field is a `BetaCredentialAlreadyExistsErrorDetails` object with two fields:

- `credential_id`, a string giving that credential's identifier, which starts with `apc_`
- `error_code: "credential_already_exists"`

Viktor reads `credential_id` to learn which existing credential has the same hosts and path prefixes.